**Where Android Contact Center work goes next**

Work with the Zoom Contact Center SDK for Android can extend into neighboring topics. Automating Contact Center through its API is routed to the partner-built Zoom plugin's `rest-api` skill, and questions of Contact Center app and engagement context are routed to the plugin's `zoom-apps-sdk` skill. These two routes appear under "Common Chains" in the `contact-center/android` skill, stored in Anthropic's anthropics/knowledge-work-plugins repository.